A travel-booking startup runs its hotel inventory tools on a remote server that speaks MCP, the protocol through which a server offers tools to a model. To let Claude use them, the developer wrote a relay that connects to that server, copies its tools into each request and forwards every call Claude makes.

The MCP connector, a beta feature of the Claude Messages API, covers this job. It lets Claude call tools hosted on a remote MCP server directly from the Messages API, and Anthropic makes the MCP connection server-side. The developer names the server in `mcp_servers`, references it with an `mcp_toolset` entry in `tools`, and sends the beta flag. In Python:

```python
client.beta.messages.create(
    model="claude-opus-5-6", max_tokens=1024,
    betas=["mcp-client-2025-11-20"],
    mcp_servers=[{"type": "url", "url": "https://example/sse", "name": "hotels"}],
    tools=[{"type": "mcp_toolset", "mcp_server_name": "hotels"}],
    messages=[{"role": "user", "content": "Find a room in Lisbon for Friday."}],
)
```